Seven pieces of information are gathered when a matter is opened in Anthropic's litigation-legal plugin from the claude-for-legal repository. Claude is told to ask who is being represented (for in-house counsel, the internal business unit), who is on the other side (there may be more than one counterparty), what type of matter it is and what confidentiality level applies. It also collects 2–5 sentences of key facts, any overrides to the practice playbook specific to this matter, and the slugs (short folder names) of related matters. Together these make up the intake interview run by `/litigation-legal:matter-workspace new <slug>`.